A payroll automation vendor on Amazon Bedrock postponed rewriting its desktop-control code, since the older definition kept working there with Claude Opus 5.5. Upgrading to Claude Opus 5.6 now produces a 400.

The Bedrock exception does not extend to the 5.6 models. Claude Opus 5.6 and Claude Sonnet 5.6 require the computer toolset, the current request shape for computer use. The earlier computer use tools, such as `computer_20251124`, return a 400 on these models, on Amazon Bedrock as well.

The vendor replaces the old entry with the toolset, which is GA and takes no beta header, `name` or display dimensions:

```json
{"type": "computer_toolset_20260801"}
```

Its loop must then read the action from each `tool_use` block's `name` instead of `input.action`, and return one `tool_result` per call that echoes `"toolset_name": "computer"`.